`SKILL.md`, the instruction file of a Claude Code skill, enters the conversation when the skill is invoked. Claude Code doesn't re-read the file on later turns. Guidance that Claude should apply with judgment therefore needs wording that spans the whole task. "Run the tests after every edit" does this, while "Run the tests" does not. Rewording this way is the fix when Claude follows such guidance in its first response and skips it afterward.